**`thread_unsupported_request` (Claude Messages API)**

`thread_unsupported_request` is an error code of the Claude Messages API, returned with HTTP status 400. It means the request combines `thread` with a request field or an organization setting that Threads do not support. When `unsupported` is present, it names the field or setting in question. The caller either sends the full conversation without `thread` or changes that field. The type of the error's `details` is `ThreadUnsupportedRequestErrorDetails`.

```
error_code: "thread_unsupported_request"
```